Finding a company's brand materials in Tribe AI's Brand Voice plugin takes four phases. Parallel searches across platforms come first (Broad Discovery), followed by categorizing and ranking what was found (Source Triage). Content is then retrieved and extracted from the top sources (Deep Fetch), and the run ends with structured output that includes open questions (Discovery Report). The discover-brand agent carries out this algorithm autonomously.